# Claude Science on a Slurm cluster

A Slurm cluster can be connected to Claude Science with remote control, a connection made by running one command on the machine. Code then runs in a sandbox that limits the files and sites it can reach. As on any machine connected this way, a request should name the folder with the data, as in "Plot the counts in /data/liver-rnaseq." By default, Claude reads data folders without changing them and saves results in the folder chosen during setup.

There are three ways to involve Slurm, and each begins with a request or a permission from the user.

The first suits large jobs or work that needs GPUs: the user asks Claude to submit a Slurm job.

The second keeps data loaded between steps. The user asks Claude to run the chat's code in one Slurm job. That job draws on the user's allocation until one of two things happens: it has been idle for half an hour, or it reaches its time limit. The limit is 8 hours unless the user asks for a different one.

The third covers work across several nodes and the user's own Slurm scripts. Here the user allows Claude to submit the job as them, and such a job runs outside the sandbox.

A chat connected to a cluster with remote control can also use the user's own computer. Running jobs on more than one server or cluster in the same chat calls for a connection over SSH instead.